**Directory ownership for the MCP tunnel containers' user**

All three containers in the reference Docker Compose stack for a Claude Enterprise MCP tunnel run as `65532:65532`. The folder that holds the proxy's certificate, its key and the connect token gets the same user and group, with permissions `0700`. Running `sudo install -d -m 0700 -o 65532 -g 65532 data` from the deployment directory creates that folder, which is named `data`.